`svac_...` is the ID format of a Workload Identity Federation (WIF) service account on Claude Platform. The account is a non-human identity: a federated token acts as it. Creating one through the Admin API calls for `organization_role` set to `developer`, and the request needs an OAuth access token with the `org:admin` scope. A Python SDK example:

```python
import anthropic

client = anthropic.Anthropic()
service_account = client.organization.service_accounts.create(
    name="inference-worker", organization_role="developer"
)
```